Change notes keep growing in a flat-pack furniture maker's assembly-help product. The team stores each assistant's history as one label value, and the latest note is 700 characters long.

That exceeds what `metadata` allows on a Claude Managed Agents (beta) CreateAgent body. A metadata value can be at most 512 characters, a key at most 64, and an agent can hold 16 pairs at most. The note must be shortened, split across pairs, or moved.

The other text fields have their own limits. The required `name` is 1-256 characters. The optional `description` takes up to 2048 characters, so a 700-character note fits there. The optional `system` prompt takes up to 100,000 characters.

```json
{
  "name": "Assembly helper",
  "model": "claude-opus-5-6",
  "description": "Change notes go here.",
  "metadata": { "product_line": "shelving" }
}
```